Between the moment a set of Claude requests is handed over and the moment its answers are fetched, up to 24 hours of processing may pass. The submitted inputs and the generated outputs both need a place to wait during that gap, so they are held on the server until completion and retrieval. The Message Batches API (`/v1/messages/batches`) depends on this storage, and that dependence, with its 29-day retention, makes it ineligible for zero data retention.